**"Prove any rule you moved"**

"Prove any rule you moved" is the last measurement instruction in the merge step of Anthropic's single-agent-loop-kit, which combines two subagents into one. It applies when a hard limit from either subagent's prompt went into a tool. Claude then calls the tool directly with a case that must be refused, and keeps that call as a unit test.